Claude Design, Anthropic's tool for building interactive UI prototypes, suits four situations. It takes a written brief, sketch or reference screenshot to a working prototype with no code written by the user. It generates several variations quickly so that design directions can be compared. It supports iterating on layout, copy or interactions without editing markup, whether on the canvas, with a comment, or by asking. It can also use the team's design system, so the handoff matches what engineering will build.